**A tool call in my Agent SDK trace took a long time. How can I tell whether it was waiting for approval or actually running?**

Expand the tool span and compare its children. In Claude Agent SDK traces, every tool invocation is wrapped in a `claude_code.tool` span. Beneath it, `claude_code.tool.blocked_on_user` represents the wait for permission, and `claude_code.tool.execution` represents the tool doing its work. If the first child is long, the time went to the permission wait; if the second is long, the execution was slow. These spans appear once `CLAUDE_CODE_ENHANCED_TELEMETRY_BETA=1` is set with a trace exporter. Tracing is in beta, so the names could change in a later release.